Priyanka, who manages laptops for a university lab, named a specific model to review Claude's actions, but the choice never took hold. Her configuration also restricts which models researchers can use.

In Claude Desktop on 3P, `autoModeClassifierModel` chooses the model for the built-in safety check in Auto mode. A model that isn't listed doesn't take effect, so when `inferenceModels` is set, the classifier model's ID must appear in it, and also in any permission policy that sets the model list. This configuration sets Claude Sonnet 4.6 as the classifier model:

```json
{
  "inferenceModels": ["claude-sonnet-5", "claude-sonnet-4-6"],
  "autoModeClassifierModel": "claude-sonnet-4-6"
}
```

Priyanka replaces these IDs with her provider's, adds the classifier ID to her model list, and checks her permission policies for the same omission. A weaker model may allow actions that the default, Claude Sonnet 5, would block.